**My approval alert fires even when there's nothing to approve**

I page our on-call person on every `session.status_idled` webhook from Claude Managed Agents, thinking it means "approval needed." Lots of the pages turn out to be nothing. Also, should I filter the event list by that same name?

**Answer:** Waiting for approval is only one cause. In Claude Managed Agents (beta), the `session.status_idled` webhook fires every time a session goes idle, whatever the reason. Before paging anyone, look at the session's latest idle event. A `stop_reason.type` of `requires_action` means the session is waiting on you.

For the filter, use a different name. The webhook ends in "idled" and the session event ends in "idle":

```
webhook: session.status_idled
event:   session.status_idle
```